A deputy director at a regional food network is preparing a staff meeting and wants to send each department lead something relevant about Claude. Her leads handle very different work: gifts, volunteers, outcome tracking, budgets and the newsletter. One generic link would not serve them all.

The Claude for nonprofits collection on Claude Academy sorts its "Work smarter with Claude" resources by area of work:

- Fundraising and development
- Programs and volunteers
- Measurement and evaluation
- Finance, strategy, and governance
- Communications and marketing

The collection also has a part titled "Connect your nonprofit tools". She can direct the volunteer coordinator to programs and volunteers, the person who tracks outcomes to measurement and evaluation, and the finance lead to finance, strategy, and governance. Whoever looks after the network's software can start with connecting tools.